**The `kept` line from `claude rm` in Claude Code**

`claude rm` prints a `kept` line when you try to delete a background session whose worktree holds commits that Claude Code can't confirm are saved elsewhere. The session stays, since deleting the worktree would lose those commits. In v2.1.268 and later, a detail line below summarizes the commits and their branch:

```text
kept 7c5dcf5d — its worktree is still at “/home/you/project/.claude/worktrees/fix-login”
  2 unpushed commits on “claude/fix-login”: a1b2c3d “Fix login flow” and 1 more. They exist on no remote, so deleting the worktree would lose them.
```

If no summary is possible, that line reads `The worktree has unpushed commits`. Agent view marks the row `not removed` with the same reason.